A travel planning startup upgrades self-hosted Claude Managed Agents from 0.14.0 to 0.20.0 and sees two odd results. Its destination research agent can no longer start sessions. Its itinerary agent starts normally but has stopped looking things up online, and nothing reports an error.

Both come from one change: in releases after 0.14.0, the web tools `web_search` and `web_fetch` are off by default. The effect depends on how the agent is defined:

- An agent that names either tool and leaves that tool on can't start sessions.
- Other agents lose the tools with no error.

The remedy is to turn on web tools for the deployment. Any team upgrading from 0.14.0 or earlier should check whether its agents use `web_search` or `web_fetch` and include that step in the upgrade, since the second kind of failure gives no error to alert on.